The Managed Agents API is what provides agent configurations, the versioned resources that define a Claude agent's persona and capabilities. Its status is Beta on each platform that offers it:

- Claude API
- Amazon Bedrock
- Claude Platform on AWS
- Claude Models on Google Cloud (Anthropic managed)

On Amazon Bedrock, some aspects of defining agents in Claude Managed Agents work differently.